An operator who wants smaller dynamic workflow runs on a self-hosted Claude Managed Agents server can reduce how many agents a run may launch. Under this beta feature, an agent writes a script that starts other agents, and a single run may start 1,000 of them by default. The setting to decrease is `workflows.max_agents_per_run`. It goes in the settings file, the change must be applied, and the limit governs new runs.